**Quick cheat sheet, please: which Voyage AI embedding model goes with which kind of content?**

Beyond its general-purpose models, Voyage AI (an embeddings provider usable with Claude, since Anthropic has no embedding model of its own) offers these specialized ones:

| Content or task | Model |
| --- | --- |
| Legal tasks | `voyage-law-2` |
| Finance-related tasks | `voyage-finance-2` |
| Code retrieval and agentic coding | `voyage-code-4` |
| Chunk-level and document-level retrieval | `voyage-context-4` |
| Text, images and video | `voyage-multimodal-3.5` |

So a search over case filings maps to `voyage-law-2`, a coding agent that looks up functions maps to `voyage-code-4`, and a catalog that mixes photos, clips and descriptions maps to `voyage-multimodal-3.5`. When nothing in the table describes your data, choose among the general-purpose models `voyage-4-large`, `voyage-4` and `voyage-4-lite`.